**Our MCP server sits behind an MCP tunnel. Can our login server stay on our normal company domain if we want Claude to connect users automatically?**

No. Auto-connect is Claude's name for Enterprise Managed Auth, the Team and Enterprise plan feature that connects an organization's users to a Claude connector without an OAuth consent screen. For a server behind an MCP tunnel, it works only when your authorization server is on that same tunnel.

Claude looks at two values in your authorization server metadata, `issuer` and `token_endpoint`. Each of them must use a hostname on the connector's tunnel domain. If either one points somewhere else, such as your company domain or a different tunnel, Claude refuses the sign-in.